**How do I fetch the IP ranges my Claude organization currently allows, and what comes back?**

Call `GET /v1/organizations/ip_allowlist`, part of the beta IP allowlist Admin API. In the Python SDK:

```python
client = anthropic.Anthropic()

allowlist = client.beta.organization.ip_allowlist.retrieve()

print(f"ranges: {', '.join(allowlist.ip_ranges)}")
print(f"version: {allowlist.ip_ranges_version}")
```

The returned object has `type` set to `ip_allowlist` and three other fields. `ip_ranges` is an array of ranges such as `"198.51.100.0/24"`. `ip_ranges_version` is a string identifying this particular list, which you send back when you update it. `enforcement` describes the state of the allowlist, including whether it is on or off.